A manufacturing engineer preparing a job needs the part's revision, its process steps and parts list, and a person to contact at the supplier, and he asks where the assistant finds each. On Infor M3, the Claude for Manufacturing plugin gets none of them from the ERP. Part revision is not on the M3 item record, so it is taken from wherever the plant profile's `### ERP scope` says it lives: an item-ID suffix or the drawing. Routings and BOMs (bills of materials) are not exposed by the M3 server, so they come from the routing or BOM export, as for a NetSuite account without routings licensed. Customer and supplier contacts are absent from the search output; they come from documents or are asked for.